**`content_block_stop` when a stream is cut**

`content_block_stop` is the stream event that closes a content block, such as a text block or a tool call, in the Claude Agent SDK with partial messages enabled. If the stream is cut off mid-message, the event still arrives for the block that was open, with one exception: a tool call's block doesn't get it. So when `message_stop` (delivered on cut streams from Claude Code v2.1.290) shows up while a tool call's block remains open, treat the input of that call as incomplete.